**Why `/rewind` skips a tracked path**

The `Restored the code, but skipped N files` warning from a Claude Code `/rewind` code restore lists these reasons for skipping a tracked path:

- The path is, or became, a link or other non-regular file.
- Its directory changed since the checkpoint.
- It is on another computer and the session was resumed.
- It is behind a link in a folder that sandboxed commands can write.
- Its backup could not be safely read.
- A file could not be backed up, and files created since may be kept too.

Skipped files are left untouched.